**Q: Why bother feeding earlier analysis back to Claude on every legacy file read? What does it fix?**

A: The README for the code-modernization plugin's live pane gives two benefits for these "x-ray reads", which attach existing analysis to a legacy file when Claude reads it. It says the model stops re-deriving what three stages already worked out, and stops calling code dead that the map of the code knows is reached.

The feature also handles a path mistake. If a read misses because a cited path was taken from the workspace root, the read is told where the file is under the legacy root. The pane lists each such read with a short note.